CIMD (Client ID Metadata Document), in which Claude's `client_id` is an HTTPS URL, is normally selected by Claude only when a connector's authorization server metadata advertises two values together. One is `client_id_metadata_document_supported: true`, and the other is `"none"` in `token_endpoint_auth_methods_supported`:

```ts
token_endpoint_auth_methods_supported: ["none"],
client_id_metadata_document_supported: true,
```

If the pair isn't advertised, Claude looks for a `registration_endpoint` in the metadata instead.